Most inbound customers at Anthropic are now answered by a buying agent powered by Claude, according to Anthropic sales development leader Carl Johnson. His account also covers how this shifted the way the company's sales team works. The piece is titled "How Anthropic's sales team rebuilt inbound with Claude Managed Agents."